The universal pattern in the Zoom plugin's guide to the Video SDK for Windows is the sequence that, by the guide's account, every feature follows: navigate to the singleton helper, then use it. Subscriptions add a step, because you get the user object first and subscribe through that user's canvas.

```cpp
IZoomVideoSDKVideoHelper* videoHelper = sdk->getVideoHelper();
videoHelper->startVideo();

// For subscriptions, get user first:
IZoomVideoSDKUser* user = sdk->getSessionInfo()->getMyself();
IZoomVideoSDKCanvas* canvas = user->GetVideoCanvas();
canvas->subscribeWithView(hwnd, aspect, resolution);
```